**Q: Am I right that the On-Call Kit only gives regular status updates if we opt in, and otherwise we just ask?**

Yes. In Anthropic's On-Call Kit, anyone can ask for status in the Slack channel on demand, for example "safe to merge?", and get an answer drawn from the open incident records and the health signals in `ONCALL.md`.

Standing status is opt-in through the `weather` skill. Its routine (a standing task Claude runs on a schedule or trigger) writes a report every cycle to one linkable page and posts to the channel only on event gates. Each report is diffed against the last post the channel actually received, never against a report nobody saw.